**Q: Our project moved from standalone Claude Design to Claude, and the old chats and comments didn't come along. Can I still read them?**

Yes, in the read-only copy, until the standalone version closes on December 14, 2026. Open the project from the standalone home page, because a link to it usually opens the artifact in Claude instead. From that copy you can also download a .zip with every file in the project, including any that didn't move. Downloads don't include chats or comments, so save what you need from them separately.

Nobody can edit the read-only copy, chat with Claude in it, upload files, add comments, or duplicate it.